The Model Safety Bug Bounty Program, the Cyber Verification Program and the Anthropic Cyber Defender Program are the three security programs named in the Safeguards collection of the Claude Help Center. Two of them come with a requirements article. The Cyber Verification Program has "Cyber Verification Program Security Requirements" in addition to an article that carries the program's own name, and the Anthropic Cyber Defender Program has "Anthropic Cyber Defender Program Requirements".